**Giving an Agent SDK session specialized capabilities**

Suppose you want Claude, running through the Claude Agent SDK, to have specialized abilities that it draws on only when a request calls for them. You write out instructions and a description, add supporting resources if you need any, and package them as a `SKILL.md` file. This kind of package is an Agent Skill, and Claude invokes it at the point where it becomes relevant.